An interactive-fiction studio keeps a long setting guide that Claude consults on every turn. Its tooling lets writers pick among Fable and Mythos models, and the developer wants to store the guide once without breaking any entry in the picker.

The Files API does the storing: the guide is uploaded once, and requests cite its `file_id`, the unique ID returned at upload. These Fable and Mythos models support it:

- Fable: `claude-fable-5-2`, `claude-fable-5-1`, `claude-fable-5`
- Mythos: `claude-mythos-5-2`, `claude-mythos-5-1`, `claude-mythos-5`, `claude-mythos-preview`

A second check concerns format, since a `file_id` in a Messages request works only on models that support the file's type. Map artwork stored as images works on all current Claude models. If the guide is a PDF, the developer confirms each model in the PDF documentation.